**Searching our Java codebase for `tool_choice` turns up nothing, yet the service clearly controls which tool Claude calls. What should I be grepping for?**

Search for `toolChoice`. The Claude Messages API parameter that decides whether Claude calls a tool, and which one, is named `tool_choice`, but four SDKs spell it differently:

| SDK language | Spelling |
| --- | --- |
| Java | `toolChoice` |
| PHP | `toolChoice` |
| C# | `ToolChoice` |
| Go | `ToolChoice` |

Python code uses the plain name, as in `tool_choice={"type": "tool", "name": "get_weather"}`. If your repository mixes languages, note the capital T in the C# and Go form, since a case-sensitive search for the Java spelling will skip it. Under every spelling, the parameter has the same four options: `auto`, `any`, `tool` and `none`.